Reasoning comes first and the answer comes second in a Claude API response that contains extended thinking. To print the two separately with the Anthropic PHP SDK, iterate over `$message->content` and branch on the kind of block. The answer sits in a `TextBlock`, whose `type` is `'text'`, and the blocks placed ahead of it are instances of `Anthropic\Messages\ThinkingBlock`.

```php
use Anthropic\Messages\ThinkingBlock;

foreach ($message->content as $block) {
    if ($block instanceof ThinkingBlock) {
        echo "Thinking:\n{$block->thinking}\n\n";
    } elseif ($block->type === 'text') {
        echo "Answer: {$block->text}\n";
    }
}
```